**One failed poll is no reason to restart a runner**

A single failed poll is enough to make a Claude Code self-hosted runner report itself as disconnected, and the report clears as soon as a poll succeeds again. For operators of self-hosted environments (Team and Enterprise plans, public beta), where runners execute cloud sessions on their own hosts, this means one negative reading shouldn't trigger a restart. The value that flips between `false` and `true` is the `connected` field of the runner's `/healthz` body, available in Claude Code v2.1.347 or later.